"Hi priya@example.com" is how a language school's welcome-email service greets members of its Claude Enterprise teams, and the developer would like to use real names.

Member records from the Compliance API's List Compliance Group Members endpoint (`GET /v1/compliance/groups/{group_id}/members`) identify a person like this:

```json
{
  "user_id": "user_01WxYzAbCdEfGhJkMnPqRsTu",
  "email": "priya@example.com",
  "created_at": "2025-06-01T10:00:00Z",
  "updated_at": "2025-06-15T14:30:00Z"
}
```

The name comes from a second lookup. The organization users list, `GET /v1/compliance/organizations/{org_uuid}/users`, returns records with `id` and `full_name`. Matching a member's `user_id` to that `id` yields "Priya Sharma". Both calls need a Compliance Access Key with the `read:compliance_user_data` scope.

Storing `user_id` is useful beyond greetings, since it is the same `user_...` identifier that the Activity Feed, the chat list and the remote session list accept.